**Can Claude's text editor tool add a header comment at the very top of a file? And which extra input does reading take?**

*First week with the Claude API, so go easy on me.*

It can, through the `insert` command of the text editor tool (`text_editor_20250728`). Besides `path`, the command carries `insert_line` and `insert_text`. Your handler places the text after line `insert_line`, and `0` means the beginning of the file:

```json
{"command": "insert", "path": "src/main.py", "insert_line": 0, "insert_text": "# Entry point\n"}
```

With `insert_line` set to 12, the text would follow line 12. Reading uses `view`, which takes `path` plus an optional `view_range`, so the handler has to cope when `view_range` is absent. For both commands, check first that the untrusted `path` resolves inside your project root.